An embedded site, in Claude's MCP Apps, is a website that the app loads in an `<iframe>` inside its view. A view is one rendered instance of the app's UI in Claude. A developer could use an embedded site to show their product's own editor or dashboard within a view. The feature is meant for developers who already have a working MCP App in Claude that is served by a remote MCP server.